**Missing verdicts in Manual mode**

A verdict is the model provider's decision on an action that it reviews for safety. In Claude Desktop 19.28495.1 or later on an LLM gateway, a Claude tab session in **Manual** mode asks the provider for verdicts on shell commands. When a command gets no verdict, it usually runs. The word "usually" matters: a session whose review request meets certain errors, such as `401`, has its turn fail instead. A command that the review flags doesn't run.